Claude Code's four scheduling options are cloud scheduled tasks, desktop scheduled tasks, GitHub Actions, and the `/loop` command. Each one lets Claude handle a job automatically on a recurring basis, and they differ in where the job executes. Cloud scheduled tasks run in the cloud, which is Anthropic-managed by default. Desktop scheduled tasks run on your machine through the desktop app. GitHub Actions runs in your CI pipeline, and `/loop` runs in the current CLI session. Typical jobs include a morning review of open pull requests, a weekly dependency audit, and an overnight check for CI failures.